**Checking whether `bash` or `edit` is enabled**

Whether a Managed Agents agent on Amazon Bedrock has its `bash` or `edit` tool enabled is reported as a Boolean named `enabled`. Beside it sits `permission_policy`, which holds the permission policy for tool execution. Each of the two tools exposes both read-only attributes in its entry under `tools.agent_toolset_20260401.configs`, within the `anthropic_beta_bedrock_agent` data source of the public-beta Anthropic Terraform provider.

```
bash: enabled (Boolean), permission_policy (Attributes)
edit: enabled (Boolean), permission_policy (Attributes)
```